Claude Sonnet 5 (`claude-sonnet-5`) responds to the Messages API `thinking` field in three ways. Leaving the field out, or sending `"adaptive"`, gives adaptive thinking, where Claude determines whether and how much to think. Sending `"disabled"` turns thinking off, and it does so without the effort restriction found on Claude Opus 5 and Claude Haiku 5.5, which return a 400 error for `"disabled"` at `xhigh` or `max`. Sending `"enabled"`, the deprecated extended thinking type, results in a 400 error.